Not every download of a member's personal plugin files is certain to leave a record: the Compliance API Activity Feed may capture it, without a guarantee. That matters because the Claude Enterprise Plugins API exposes those files, even ones absent from claude.ai's admin settings, to three scopes: `read:plugins`, `read:org_audit` and `read:compliance_org_data`. With either of the last two on a key bound to the parent organization, the `organization_id` parameter extends the downloads to each organization under the parent that has access to the Plugins API.